**Five Mistaken Beliefs About Preserved Thinking**

Claude Fable 5.2, Claude Haiku 5.5 and the other Claude API models with preserved thinking validate each replayed `thinking` block against the system prompt, tool set and messages that came before it. Several plausible assumptions about that check are wrong.

**"Any touch to `tools` breaks it."** Reordering the array is not an edit, and neither is adding `cache_control` markers. Changing which tools are in the set is one. The append-only route is `tool_addition` or `tool_removal`, with the entry kept in `tools`.

**"If the tool's name is unchanged, its description can be refreshed."** Rebuilding a same-name description or schema breaks the match. Only the `inline-tools-2026-09-15` beta provides an append-only form, in which a `tool_addition` carries the new definition. Outside the beta, either resend the original bytes for the conversation's lifetime and tolerate the stale definition, or publish the revised text under a different name.

**"Old tool results are dead weight, so pruning is free savings."** Pruning them, snipping history, or deleting content after a cache breakpoint to cut cost is prefix surgery. It sits in Tier 4, the Stop tier, where no workaround exists.

**"Nothing may ever be deleted, then."** One exception holds. A secret, personal data or injected text should still come out of the conversation.

**"Every cause has some clever recipe."** A missing predecessor and an unrecorded strip-and-retry are Tier 4 as well. The sole remedy is to quit doing them.